**Which Claude SDK releases default to API version `2026-10-21`?**

Anthropic released API version `2026-10-21` on October 21, 2026, along with new versions of the client SDKs and the `ant` command-line tool that send it by default:

| Client | Version |
|---|---|
| Python SDK | 2.0.0 |
| TypeScript SDK | 1.0.0 |
| C# SDK | 13.0.0 |
| Go SDK | 2.0.0 |
| Java SDK | 3.0.0 |
| PHP SDK | 1.0.0 |
| Ruby SDK | 2.0.0 |
| `ant` CLI | 2.0.0 |

Installing one of these changes the default API version that your requests carry, so treat the dependency bump as an API upgrade as well. The guide "Migrating to API version 2026-10-21" shows how to upgrade.